An IT administrator supporting a legal department is asked which outside services a new plugin can link to before it is rolled out. The plugin is `ip-legal` from Anthropic's claude-for-legal repository, and it ships with five connectors configured in the file `.mcp.json`.

Three serve research. Solve Intelligence offers patent and non-patent literature search, SEP technical standards, prior art and claim analysis. CourtListener covers U.S. court opinions, PACER dockets and citation verification. Descrybe provides primary law research by concept or wording, citation treatment and quoted-language verification.

The other two reach the team's own material. Slack lets the plugin search messages, read channels and find discussions, and Google Drive lets it search, read and fetch documents. The administrator will find `.mcp.json` at the top level of the `ip-legal/` folder.